Less than 10% of workers were AI-proficient, according to data gathered by the AI upskilling firm Section and cited in an Anthropic customer case study. The number was offered as evidence for the statement that AI is "crashing into the workforce, but the workforce isn't ready." The person who made that statement and cited the data was Section's COO, Taylor Malmsheimer.